**A permission mode that a project file can't switch on in Claude Code**

Writing `auto` or `bypassPermissions` as the default mode in `.claude/settings.json` or `.claude/settings.local.json` changes nothing, because Claude Code does not accept those two values from either file. They work from user settings or from an organization's managed settings, and `--permission-mode` covers a one-session need. Versions older than v2.1.257 did honor `bypassPermissions` wherever it was written. The key involved is `permissions.defaultMode`.